**Briefing for IP paralegals: reading the initialisation summary**

The `/ip-legal:portfolio` skill in Anthropic's claude-for-legal repository (IP Counsel plugin, `ip-legal`) shows a summary at the end of its Initialise mode, Mode 1. That mode runs with `--rebuild` or when there is no register of IP assets yet. It starts by reading `~/.claude/plugins/config/claude-for-legal/ip-legal/CLAUDE.md`, determines the source of the portfolio data, computes deadlines asset by asset, and writes `portfolio.yaml`. The summary then appears in this form:

```
Portfolio register initialised.

Assets: [N]
  Trademarks: [N]   ([N registered] / [N pending])
  Patents:    [N]   ([N granted] / [N pending])
  Copyrights: [N]
  Designs:    [N]
  Domains:    [N]

Deadlines computed: [N]
Agent-managed / jurisdiction TBC: [N] — confirm with foreign associates
Unknown (missing key dates): [N] — fill in before relying on reports

Run /ip-legal:portfolio --report to see what's due.
```

Two lines call for follow-up. The agent-managed or jurisdiction-TBC count is for confirmation with foreign associates. When the skill does not know a jurisdiction's rules, Claude is told to place a stub in the register's `custom_rules` block, set `agent_managed: true` on the asset, and add a TODO to confirm with the foreign associate.

The unknown count covers assets that lack a date needed for computation, such as a trademark without a registration date or a patent without a grant date. Each of these has an empty `next_deadlines` list and a note in `notes`, so no deadline has been calculated for it. Those dates should be supplied before anyone relies on a report.